**Which Anthropic policy covers health apps connected to Claude**

When a user in a US state that has consumer health data laws chooses to integrate a third-party health application with Claude, a dedicated Anthropic policy applies. It was described as new when Anthropic linked to it from the Privacy Policy, one of two minor updates that took effect on January 12, 2026. The document is called the Consumer Health Data Privacy Policy.